After weeks of prompt work, a construction software team sees far fewer errors in the bid summaries that their Claude API tool produces from tender documents. The prompt now lets Claude say it doesn't know, requires supporting quotes, and limits it to the supplied files. A manager proposes dropping the estimator's review before multimillion-dollar bids go out.

The review should stay. Anthropic's techniques significantly reduce hallucinations, meaning generated text that is factually incorrect or inconsistent with the context, but they don't eliminate them entirely. The guidance is to always validate critical information, especially for high-stakes decisions, and a large bid is such a decision.

What the team has built can support the check. Because Claude cites a quote and source for each claim, the summary is auditable: the estimator can take each deadline, quantity and price and confirm it against the tender document itself.